A user who watches an agent run one tool after another with nothing on screen may assume that it is stuck. A status line helps, for example one saying that tokens in auth.py last an hour and that Claude is now checking whether session.py refreshes them. On supported models such as Claude Opus 5.6, Claude writes this kind of short, user-facing note between tool calls. It covers findings and the next step, and it is separate from reasoning. Claude Platform calls these notes progress updates; displaying them is in beta on the Messages API.